**Q: Claude returned an empty string through the Messages API, yet the response shows output tokens above zero. Is the count wrong?**

The count is behaving as designed: `usage.output_tokens` is non-zero even for an empty string response. The API transforms each request into a format suitable for the model, and the model's output goes through a parsing stage before it becomes an API response. As a result, the token counts in `usage` don't match one-to-one with the visible content of the request or the response.

The `usage` object reports billing and rate-limit usage. Anthropic's API bills and rate-limits by token counts, since tokens represent the underlying cost to its systems.